Supplying your own tool results from inside the beta tool runner loop of a Claude API SDK goes through a differently named method in each language. Java calls `runner.setNextParams` and Ruby calls `runner.feed_messages`. TypeScript uses `runner.pushMessages` and PHP `$runner->pushMessages`, both of which block the tool function only if each call receives a `tool_result`. Python has `runner.append_messages` and C# has `runner.PushMessages`, yet in both the function executes regardless. Go developers will find `AppendMessages`, which looks similar but performs no such take-over.